Priya, a finance analyst, has already calculated this quarter's budget variances in her spreadsheet. She doesn't want anything recalculated. She wants help putting the numbers into a readable summary, and she wants to steer each step herself.

In unified Claude, which joins chat and Claude Cowork for members of a Claude Enterprise organization, what Priya needs is chat. Chat is the back-and-forth pattern: the member asks, Claude responds, and the member decides what happens next. She shares the variances she has worked out, asks Claude to help draft a summary, reads the reply, and chooses her next request. That differs from agentic work, in which Claude runs code or works with files and hands back finished work to review. Priya doesn't have to pick between the two before she starts, because both kinds of work can happen in one conversation.